Rows with `product: null` in the Claude Enterprise Analytics API contain usage or cost that is not attributed to a known product. They occur in cost and usage reports grouped by `product`. Some usage and cost from the most recent hours can sit in these rows until a later data refresh assigns the product. Because of that move, a repeat request for recent days should replace the stored rows. Merging them risks counting the same cost twice.